**Organization-wide mode after group-based mode**

Organization-wide mode delivers a single Claude Code server-managed configuration to members, and an Enterprise organization can return to it after trying group-based mode, where each group has its own configuration. The switch back is in the same banner at the top of the Managed settings page on claude.ai that turned group-based mode on. The organization-wide configuration, if one exists, applies again, and the group configurations are retained.